Claude Models on Google Cloud (Google managed) makes OpenTelemetry tracing available for the Messages API, and every Claude model is included. OpenTelemetry is a vendor-neutral standard supported by most observability platforms; it captures a request as a trace composed of steps called spans. On this Google managed offering, the listed tracing support ends with the Messages API, and Managed Agents is not named as a supported API.